**If I reword a prompt in the Anthropic Console, can I rerun the same tests and look at the old and new outputs together?**

Yes to both. The Anthropic Console lets you create a new version of a prompt and re-run the test suite, the set of test cases you have assembled, so you can iterate quickly. It also displays the outputs of two or more prompts side by side, so the comparison is not limited to a pair. Anthropic said in its July 9, 2024 announcement that refining a prompt now took fewer steps as a result of versioning and re-running.